Setting `otlpAuthMode` to `inference-credential` in Claude Desktop on 3P (third-party deployments, version 1.30096.1 onward) sends the user's bearer-token inference credential to the OpenTelemetry collector, which must accept it as issued. The mode does not cover every credential. An AWS profile, a Google credentials file and a Claude Console sign-in are examples of credentials that are never sent. In those cases telemetry still exports, but without the header, and `otlpHeadersHelper`, a script that prints collector headers as JSON, should be used instead.